While tidying up, an admin at an architecture practice wants to delete a design system's artifact that a colleague moved from standalone Claude Design to Claude, figuring he can bring it over again.

Deleting removes the artifact's link, version history, comments, and any changes or sharing made in Claude. The design system can't be moved again if the artifact is deleted when:

- its owner has left the organization;
- someone other than the owner would do it (an admin or the Primary Owner can delete the artifact but can't move the design system);
- Artifacts, Design systems, or Claude Design is off for the organization or the owner's role, or a payment is past due;
- the account is on the Free plan;
- the organization has the HIPAA-ready configuration.

He isn't the owner, so he shouldn't delete it. Anyone unsure should contact support first.